At a small publishing house, Renée has an agent prepare manuscripts for print: clean the text, check the image credits, build the file, then proof it. Her instructions are one long paragraph, and sometimes the agent builds the file before the credits have been checked.

Her Agent Skill, the `SKILL.md` instructions the agent follows, needs an explicit checklist. A checklist helps the agent track its progress through a multi-step workflow and avoid skipping steps. It matters most when steps depend on one another or when there are validation gates, meaning checks that must pass before the work continues. Renée's job has both, so she rewrites the paragraph as checkboxes:

```markdown
Progress:
- [ ] Step 1: Clean the text
- [ ] Step 2: Check image credits
- [ ] Step 3: Build the file
- [ ] Step 4: Proof the output
```